About 2 hours of human time is the total that the fictional web-shop example in Anthropic's oncall-kit repository gives for setting up an on-call with Claude. That figure belongs to the made-up run and covers five stages taken in order: discovering, mining, interviewing, validating and installing. The On-Call Kit labels them Phase 0 (Discover), Phase 1 (Mine), Phase 2 (Interview), Phase 3 (Validate) and Phase 4 (Install).